To give Claude a task from inside a Slack thread, a person in the channel tags `@Claude` into that thread and assigns the work. No particular role in the channel is needed for this step, since anyone there can do it. The Slack integration that makes it possible is Claude Tag, which runs `@Claude` in a team's channels for organizations on Team and Enterprise plans.